Priya runs a three-person mobile games studio and wants a morning summary of her app's crashes, but she would rather be walked through the setup than read every script. The Sentry triage quickstart for Claude Managed Agents, in `managed-agents/sentry` of the anthropics/claude-quickstarts repository, has one entry point for her:

```bash
cd managed-agents/sentry
./start.sh
```

`start.sh` installs or updates Sentry's Agent Plugin for Claude Code and then launches the guided setup. It also writes `.claude/settings.json`, the file that enables the plugin at project scope. The plugin gives the setup conversation an authenticated Sentry MCP connection, so Claude can list Priya's organizations and projects and confirm the target with her instead of guessing. If Claude reports the plugin's `sentry` server as unauthenticated, she runs `/mcp` inside Claude Code and signs in.